**Photos and locked workbooks in the same error bucket**

Curators at a museum upload object photographs, loan spreadsheets, and old Office documents to claude.ai. A weekly report lists every upload whose Microsoft classification couldn't be shown, and hundreds of photos bury the few documents worth a look.

The Compliance API already separates these cases. Its `purview_sensitivity_labels` object, which carries Microsoft Purview sensitivity labels in beta for Claude Enterprise organizations, has a `type` field:

- `not_applicable` means Anthropic doesn't read labels from that kind of file, such as an image.
- `unreadable` means Anthropic couldn't read a label, for example from a damaged, password-protected, or older-format Office file.

Filter the `not_applicable` rows out of the report and keep the `unreadable` ones. A password-protected workbook or an older-format Office document can land in that second group, where someone can open the original to see its label.